**I was about to hand-write code that stitches Claude's stream events together and catches failures. Is that the recommended way?**

The best practice for streaming error recovery on the Claude Messages API is to rely on the SDK's built-in message accumulation and error handling. Accumulation means the SDK assembles streamed events into a message for you. In the Python SDK, `get_final_message()` returns the complete `Message` object:

```python
client = anthropic.Anthropic()

with client.messages.stream(
    max_tokens=1024,
    messages=[{"role": "user", "content": "Hello"}],
    model="claude-opus-5-6",
) as stream:
    message = stream.get_final_message()
```

The result is identical to what `client.messages.create()` returns, while the SDK streams internally.